**Q: To cancel a message batch in the Go SDK I just call Delete on it, right? Same thing?**

No. The Anthropic Go SDK has one method for cancelling and another for deleting, and they differ in endpoint, params type and return type.

`client.Messages.Batches.Cancel` sends POST /v1/messages/batches/{message_batch_id}/cancel. It takes an `anthropic.MessageBatchCancelParams` and returns `(*anthropic.MessageBatch, error)`.

`client.Messages.Batches.Delete` sends DELETE /v1/messages/batches/{message_batch_id}. It takes an `anthropic.MessageBatchDeleteParams` and returns `(*anthropic.DeletedMessageBatch, error)`.

Each one receives the context first, then the batch ID as a string, then its params value.

```go
// cancelBody is an anthropic.MessageBatchCancelParams
batch, err := client.Messages.Batches.Cancel(ctx, messageBatchID, cancelBody)

// deleteBody is an anthropic.MessageBatchDeleteParams
deleted, err := client.Messages.Batches.Delete(ctx, messageBatchID, deleteBody)
```